`option.WithResponseInto(&response)` goes after the params in a `client.Messages.New()` call and gives Go code the raw HTTP response from the Claude API. Declare `response` as an `*http.Response` and pass its address. The Anthropic Go SDK still returns the parsed message, so once the error is handled, `message.Content`, `response.StatusCode` and `response.Header` can all be read.

```go
var response *http.Response
message, err := client.Messages.New(
	context.TODO(),
	anthropic.MessageNewParams{
		MaxTokens: 1024,
		Messages: []anthropic.MessageParam{
			anthropic.NewUserMessage(anthropic.NewTextBlock("Define a monoid.")),
		},
		Model: anthropic.ModelClaudeOpus5_6,
	},
	option.WithResponseInto(&response),
)
if err != nil {
	panic(err.Error())
}
fmt.Printf("%+v\n", message.Content)
fmt.Printf("Status Code: %d\n", response.StatusCode)
fmt.Printf("Headers: %+#v\n", response.Header)
```